**Q: I maintain an MCP client. Why were elicitation defaults designed as a plain optional field, and how much work is supporting them?**

SEP-1034, the Model Context Protocol proposal from 2025-07-22, gives three reasons. First, `BooleanSchema` already had `default?: boolean`, so the proposal followed that precedent for strings, numbers and enums and avoided creating a new mechanism. Second, leaving defaults optional preserves backward compatibility. Third, the design keeps client implementations simple. As for effort, the working implementation that accompanied the proposal showed that a client needs minimal changes, about 10 lines of code, to display defaults in elicitation forms, which are the on-demand requests for information that tools make.